**"Set benchmarks for the progress that matters to you"**

"Set benchmarks for the progress that matters to you" is a part of AI Fluency for Scientists (beta), a Claude Academy course. It teaches that new models come out often and that their public scores say little about your own work. You build a repeatable benchmark of the tasks you care about and decide in advance what you will do when AI gets better at them. With it, you can tell in minutes whether a new model is better at your work.